**The pipeline of riv2025-long-horizon-coding-agent-demo**

The harness of riv2025-long-horizon-coding-agent-demo, the system that runs its coding agent, is a serverless event-driven pipeline. A GitHub issue approved with a 🚀 reaction passes through two GitHub Actions workflows, `issue-poller.yml` and then `agent-builder.yml`, and reaches a Docker container on AWS Bedrock AgentCore. There a Git post-commit hook auto-pushes the agent's work to the `agent-runtime` branch. The `deploy-preview.yml` workflow deploys that work to S3 + CloudFront, and the live preview URL is posted to the issue.